**Preventing an action that a waiting call would take**

To keep a pending tool call from acting, it's tempting to get the server to drop it. Claude Managed Agents (beta) with async tools does drop calls that are waiting for your answer, both when you remove the call's tool by updating the agent's tools on the primary thread and when the server ends the call's script. The result is known as a closed call. Don't depend on it if the session uses a self-hosted sandbox, where a worker may run the call regardless, for example the next time it claims the session.